**Workload Identity for the self-hosted Agent Proxy in Kubernetes**

Workload Identity lets Claude Code's self-hosted Agent Proxy, running in Kubernetes on Google Cloud, read Secret Manager as its Kubernetes service account's identity. Set it up when secrets file entries use `gcp-secretmanager:` material. Then check that nothing else can run as that namespace and service account in any cluster that shares the same workload identity pool, not just in the proxy's own cluster.